The wedding that Hannah planned in spring is over, yet her Claude project for event work still holds the superseded seating charts, three rejected menus, and old vendor quotes. She has never deleted anything from it. Now she wants her chats about the autumn events to have as much room as possible and her plan's allowance to last. The context window, which is how much information Claude can work with in a single chat, has a fixed size for her plan that she can't raise. One way to maximize the space that is available, and to optimize usage limits as well, is to remove unused project files. Hannah should clear out the files she's no longer actively using and repeat the cleanup regularly, for example after each event wraps up.